**I'm a junior lawyer and new to these tools. If I add the Aptus.AI - NextOS plugin to Claude, what kinds of things can I actually ask it to look up? Do I need some special query syntax?**

No special syntax is needed, because you ask in natural language. The Aptus.AI - NextOS plugin handles three kinds of request. First, you can name a law, regulation or supervisory document, and it finds what that text provides on your point. Second, you can give the citation of a court ruling, and it finds what the ruling holds. Third, you can describe a question in your own words, and it finds which legislation and case law bear on it.